An inventory dashboard for a chain of hardware stores has a stock-lookup tool that Claude can call. The developer, working in C#, would like Claude to invoke that lookup from code it runs, and wants to know which SDK types to reach for.

The matching feature on Claude Platform is programmatic tool calling. In the Anthropic C# SDK it rests on three key types: `CodeExecutionTool20260120`, the code execution tool; `ToolResultBlockParam`, the block that carries a tool's result; and `ContentBlockParam`, the request-side content block type.

Programmatic tool calling is non-beta. The dashboard sends its requests through `client.Messages.*` and imports `Anthropic.Models.Messages`, taking care to use that namespace's `MessageCreateParams` because the beta namespace defines a class with the same name. The date suffix needs attention as well: `CodeExecutionTool20260521` is the type listed for Agent Skills, while `CodeExecutionTool20260120` is the one listed here.